To run a process the way a team would, Claude in Claude Cowork may need to be told what to do, given raw materials, shown what good looks like, and equipped to handle repeatable steps consistently. Each need has its own kind of file: instructions in `SKILL.md` for the first, assets for the second, references for the third, and scripts for the fourth. These are the four building blocks that can go into a skill, the reusable playbook folder Claude follows for a matching task.